**Making jsoncpp headers visible to a Zoom Meeting SDK build on Windows**

A Zoom Meeting SDK project in Visual Studio has to be able to find the jsoncpp headers. The library is installed through vcpkg with `.\vcpkg install jsoncpp:x64-windows`, and its header folder goes into Additional Include Directories:

```
C:\vcpkg\packages\jsoncpp_x64-windows\include
```

Another route is choosing Yes under Project Properties → vcpkg → Use vcpkg manifest. When the jsoncpp include path is left unconfigured, the build fails with "Cannot open include file 'json/json.h'", an error covered in the Zoom plugin's Windows reference in Anthropic's knowledge-work-plugins repository.